"Summarize the benefits of type safety in one sentence." To get a prompt like that to a running Claude Managed Agents session from the shell, place it in a `text` block, put the block in `content`, and mark the event as `user.message`. The `ant` CLI delivers the event to the session named by `--session-id` using `ant beta:sessions:events send`:

```bash
ant beta:sessions:events send --session-id <session_id> \
  --event '{type: user.message, content: [{type: text, text: "Summarize the benefits of type safety in one sentence."}]}'
```